# Worked Example: One Requisition Through the `recruiting-pipeline` Stages

This example follows an imaginary opening through the stages defined by `recruiting-pipeline`, a skill in the HR plugin of Anthropic's anthropics/knowledge-work-plugins repository. The day numbers are made up for illustration, while the stage descriptions and key actions are the skill's own.

- **Day 0:** The requisition (req) opens.
- **Day 5, Sourced:** A candidate has been identified and contacted. The skill's key action here is personalized outreach.
- **Day 12, Screen:** A phone or video screen takes place in order to evaluate basic fit.
- **Day 21, Interview:** The candidate attends on-site or panel interviews, for which the skill calls for structured evaluation.
- **Day 24, Debrief:** The team reaches its decision, and the key action is calibrating feedback.
- **Day 27, Offer:** The offer is extended, with work on the comp package and negotiation.
- **Day 33, Accepted:** The candidate accepts, and the transition to onboarding begins.

Two of the skill's metrics concern the end of this sequence. Time to fill is defined as the days from the req opening to the offer being accepted. In this example the count starts on day 0, before any candidate was sourced, and stops on day 33, which gives 33 days.

Offer acceptance rate compares offers extended with offers accepted. If the same imaginary team extended five offers across several openings and four were accepted, the comparison would be four accepted out of five extended.